**`/logout` and rate limits on Google Cloud's Agent Platform**

The `/logout` command is unavailable in Claude Code when it uses Google Cloud's Agent Platform (formerly Vertex AI). The reason is that authentication in this setup is handled through Google Cloud credentials. Rate limit increases also go through Google: to raise your rate limits for Claude Code on Agent Platform, contact Google Cloud support.